Can a research assistant built on Amazon Bedrock's `bedrock-mantle` endpoint have Claude use the web search or web fetch tool? It cannot, and code execution and advisor are missing too, since all four are server-side tools, which that endpoint doesn't support. Programmatic tool calling, the MCP connector, and Agent Skills are also unavailable there, under the category of agent infrastructure. Claude Managed Agents has a separate endpoint and a separate list of gaps.